Pacing and enforcement are different goals. A developer running an agentic loop on the Messages API may want the model to spread its work across a token allowance during that single loop. The feature for this is `task_budget`, whose unit is tokens and whose effect is advisory. It should not be relied on as a hard stop on spending. A platform-enforced dollar cap is what a Claude Managed Agents session budget provides, for one Managed Agents session.